**Self-test: agents and sessions in Claude Managed Agents (PHP SDK)**

Cover the answers and try each question. In Claude Managed Agents, an agent is a persistent, versioned object and a session is a run that uses one. The PHP calls sit under `$client->beta`.

**1. A project has a client and an environment. Can it open a session yet?**
No. `$client->beta->sessions->create` refers to an agent that must exist beforehand, so `$client->beta->agents->create()` has to come before any session.

**2. Which object carries `model`, `system` and `tools`?**
The agent. All three are set on the agent object.

**3. One run needs a different system prompt. What is the mechanism, and how far does it reach?**
The session's `agent` parameter has a form called `agent_with_overrides`. Values supplied that way replace the agent's settings for that single session and no other.

**4. Give a plain and a typed value for the `agent` argument.**

```php
agent: $agent->id
agent: BetaManagedAgentsAgentParams::with(id: $agent->id, version: $agent->version)
```

The first line passes only the ID. The typed line passes the ID together with the version.

**5. Why does the SDK version matter for the typed line?**
Anthropic's PHP examples for Managed Agents are written for SDK 1.0.0 and up. On releases older than that, most `::with()` calls need a `type:` argument, which the examples leave out.

**6. You have seen `agent_with_overrides` in a cURL request. May you derive the PHP class and field names from it?**
No. Neither cURL shapes nor another language's SDK are a safe basis for PHP classes, methods, namespaces or fields. Look the binding up in the PHP SDK repository or on the relevant documentation page.